**Making a block on a skill hold**

A team lead named Farid wrote a permission rule to stop his group from using one skill in Claude Code. He wants to know if the rule still holds when Claude Desktop delivers that skill as a plugin, or when the skill goes by another name.

Claude Code 2.1.283 widened two kinds of deny rule. A rule of this form now also blocks the skill when Claude Desktop delivers it as a plugin:

```
Skill(anthropic-skills:<name>)
```

A deny rule of this second form now matches the skill's alias and its display name:

```
Skill(skill:<name>)
```

Farid replaces `<name>` with the skill he means to block. The first form covers delivery as a Claude Desktop plugin, and the second covers the skill's alternative names.